**Writing my Claude Code status line in Node.js. Can I just call `JSON.parse` in the first `data` event on stdin?**

Wait for the `end` event instead. Node.js reads stdin asynchronously, so Claude Code's examples append each chunk to a string in the `data` handler and parse the complete JSON inside the `end` handler. For fields that may be null, optional chaining (`?.`) plus a default keeps the script safe, as in `data.context_window?.used_percentage || 0`.

```javascript
#!/usr/bin/env node
let input = '';
process.stdin.on('data', chunk => input += chunk);
process.stdin.on('end', () => {
    const data = JSON.parse(input);
    const model = data.model.display_name;
    const pct = Math.floor(data.context_window?.used_percentage || 0);
    console.log(`[${model}] ${pct}%`);
});
```